A construction firm's weekly summary shows an estimator with zero Claude spend, although colleagues watched her work on bids with it all week. The request behind the summary succeeded, and the logs contain no failure.

The number came from `period_to_date_spend` in the Spend Limits API, which is available to Claude Enterprise organizations only. The spend reading behind that field can be temporarily unavailable, and when it is, the field reads `"0"` with no error raised. A `"0"` is therefore no proof that a member spent nothing, and the field should be treated as informational.

For per-member cost reporting, the summary can draw on the cost endpoint of the Usage and Cost Analytics API, which reports spend across a date range and can group it by member. That endpoint requires the `read:analytics` scope.